**Checking that the Daytona demo creates a sandbox**

A line shaped like `[webhook] work=... session=... sandbox=... (created)` in uvicorn's output is what the claude-quickstarts Daytona demo shows when tested. To produce it, start a session whose first event is a `user.message`. From the `daytona` directory, the IDs come out of the lockfile:

```sh
lock=../webhook-demo/claude-lock.json
agent=$(jq -r '.resources["./agents/webhook-demo.md"].id' "$lock")
environment=$(jq -r '.resources["./environments/webhook-demo.yaml"].id' "$lock")
ant beta:sessions create --agent "$agent" --environment-id "$environment" \
  --initial-event '{type: user.message, content: [{type: text, text: "Which tools do you have? Try each one."}]}'
```

The final command, `ant beta:sessions create`, is the test itself.